**Q: I already have one Zoom webhook subscription. Is there any point in making a second one?**

Yes. The webhooks subscriptions reference in the Zoom plugin (`partner-built/zoom-plugin` in Anthropic's knowledge-work-plugins repository) says you can create multiple Zoom webhook subscriptions, and it gives four reasons to do so. You can send different events to different endpoints. You can keep production and development endpoints separate. You can organize subscriptions by event type. And you can route events to different microservices. A subscription here is the pairing of an HTTPS endpoint with a list of Zoom events it should receive, so a second one lets, say, recording events reach a different service than meeting events.